# Code Review: Naming a State Handle in MCP Tools

A pull request migrates a shopping server from Model Context Protocol (MCP) sessions to explicit state handles, the pattern described in SEP-2567 (created 2026-03-11, status Final). A handle is a server-minted ID that the model carries from one tool call to the next. The submitted tool surface, in outline:

```text
create_basket()        -> returns id
add_item(cart, ...)
```

**Comment 1: use one name on both sides.** The creating tool returns `id` and the consuming tool accepts `cart`. Nothing in MCP tells the client or the model that these are the same value. The link between the output of `create_basket` and the input of `add_item` is inferred from names and tool descriptions, because there is no declaration for it. Please rename both and state in the `add_item` description that the value comes from `create_basket`:

```text
create_basket()            -> returns basket_id
add_item(basket_id, ...)
```

**Author's reply.** Can I give the field a handle type so that the link is formal?

**Comment 2: SEP-2567 defines no such type.** It intentionally adds no protocol-level handle concept. On the wire, `basket_id` is an ordinary string.

**Author's reply.** I remember reading about a tool annotation that marks a result field as a handle.

**Comment 3: that is future work.** SEP-2567 mentions the annotation, along with shared JSON Schema `$defs` referenced across a server's tool input and output schemas, as options for a follow-up proposal. It defines neither one. Both were left out so that the proposal contained only the minimum needed to remove sessions.